**`kid` and `alg` in Claude sign-in keys and ID token headers**

`kid` and `alg` label every key published at the `jwks_uri` for signing in with Claude, a Beta Service; that URL is `https://identity.anthropic.com/users/jwks.json`. The set mixes two key types: P-256 elliptic curve keys, used for ES256, and RSA keys, used for RS256. The same two values appear in the header of each ID token, where they describe the key that produced the signature. An app reads them from the header to select the matching key from the set.